**Structured outputs schemas for detected image elements**

A structured outputs schema defines the JSON shape that Claude's answer takes on the Claude API. Applied to image coordinates, it makes Claude return locations as machine-readable JSON instead of prose. One workable design is an object that holds an `[x1, y1, x2, y2]` array for each detected element. The result could look like the following, where the field names are the developer's choice and the numbers are illustrative:

```json
{
  "elements": [
    {"label": "table", "box": [40, 120, 880, 610]}
  ]
}
```